**`Cannot prompt because user interactivity has been disabled` in Claude Code**

When this message appears during a watch, Claude's ongoing work on a pull request after `/ship` or `/steward` in Claude Code, git needed a sign-in and couldn't ask for it. Git already has a credential helper in this case, so you only need to sign in. Open a second terminal in your checkout, run the following command, and sign in when git asks:

```bash
git push --dry-run --no-verify origin HEAD
```